Deriving a tolerance from the kind of feature, or from what is typical, is forbidden outright in the intake form that `customer-inquiry-intake` produces in the claude-for-manufacturing plugin. That is why the `reading_basis` field, which says how each spec was read, has no option for it. If a value in the customer's package exists but cannot be made out, the skill leaves both `nominal` and `tolerance` null and a person reviews the line. The spec is then marked `unreadable_flagged`.